Your code never has to decrypt advice to keep a multi-turn Messages API conversation informed. With the beta advisor tool, an executor model consults an advisor model, and every advisor model follows one rule: return the result block as received. When a `claude-sonnet-5` executor is advised by `claude-opus-5-6`, the server handles decryption on the following request and places the advice in the executor's prompt. The encrypted content that makes this trip has the type `advisor_redacted_result`.